**Lowering a Claude API bill when quality can't move**

A team that must keep output quality fixed still has room to spend less on the Claude API. It can cache repeated context, trim unneeded tokens, audit its prompt against the model it runs, and send jobs able to wait as long as 24 hours through batch processing, accepting slower results for half price. One trimming technique needs care: in Anthropic's internal, directional runs, context editing lost money on a short run and had no effect on a long one. These four levers are the free wins.